**Public and private projects in Claude**

Claude offers project visibility and sharing features on Team and Enterprise plans. A person who creates a project on one of these plans picks one of two starting settings. A Public project can be viewed and used by everyone in the organization. A Private project can be viewed and used only by invited members. Public projects can be disabled for an organization, so everything said here about the public setting assumes that they are enabled.

When a project is public, any other member of the organization can locate it by browsing or searching the Team tab in the Projects section, and can then start a chat in it. This openness does not extend to conversations. Each user's chats inside a public project stay private, and other members cannot reach them unless that user shares them manually.

The private setting is labeled "Only people invited." Under it, the creator is by default the sole user with access. The project's chats, project knowledge, and artifacts are closed to other members unless those members are explicitly invited.

The starting choice is not permanent. The creator can change it in either direction at any time:

1. Open the project.
2. Click the "Share" button to the right of the project name.
3. Under General access, click the current setting and choose the other one.

Selecting "Only people invited" turns a public project private, and selecting "Everyone at [your organization]" turns a private project public.